A request to add members to a group can fail after part of it has taken effect, leaving some of the requested people already in the group. The Compliance API reports the failed request in `GET /v1/compliance/activities` as `group_member_addition_failed`. Anyone reading that activity should allow for a partial addition and not assume that nobody was added.